**Q: When Claude builds a model with the initiating-coverage skill, how does it break down sales and marketing spend?**

The initiating-coverage skill, part of the equity-research plugin in Anthropic's financial-services repository, gives a Sales & Marketing (S&M) template in Task 2 (Financial Modeling). The rows start with staffing and work down to a total:

```
S&M Headcount
S&M Comp per head
S&M Personnel Costs
Marketing Spend
S&M Other Costs
Total S&M
% of Revenue
```

Headcount and compensation per head come first, followed by personnel costs. Marketing spend and other S&M costs are separate lines beneath them. Total S&M is then expressed as a percentage of revenue in the last row.